An operating partner hears two reports from a portfolio company in one week. The support lead says many accounts cancelled, while the controller says little revenue was lost. Both can be right, and the unit-economics skill in the private-equity plugin of Anthropic's anthropics/financial-services repository has a term for each report.

Logo churn is the percentage of customers lost. Dollar churn is the percentage of revenue lost, and the skill notes that it is often different from logo churn. The support lead is describing logo churn, and the controller is describing dollar churn.

To see growth within existing accounts, the partner can look at a third measure in the skill, the expansion rate. It is upsell plus cross-sell as a percentage of beginning annual recurring revenue (ARR).